Asking for progress notifications, stating a protocol version, declaring capabilities and passing trace context are all done through metadata keys that the Model Context Protocol (MCP) 2026-07-28 reserves in `_meta`. For progress notifications the key is `progressToken`. For OpenTelemetry propagation the keys are `traceparent`, `tracestate` and `baggage`. A request's version goes in `io.modelcontextprotocol/protocolVersion`, its client capabilities in `io.modelcontextprotocol/clientCapabilities` and its minimum log level in `io.modelcontextprotocol/logLevel`. Name and version are reported in `io.modelcontextprotocol/clientInfo` by clients and in `io.modelcontextprotocol/serverInfo` by servers. Tying a notification to its subscription is the job of `io.modelcontextprotocol/subscriptionId`.